**Building an MCP server instance for one authenticated caller**

An MCP server instance can be built for a single authenticated caller when the server runs over HTTP on v2 of the MCP TypeScript SDK (`@modelcontextprotocol/server`). This works because the factory function that constructs the `McpServer` is given the context of the incoming request, and `authInfo` is available on it. The condition is that the factory sits behind `createMcpHandler`, written as `createMcpHandler(({ authInfo }) => ...)`, where the arrow function takes the place of a plain `createServer` reference.